**Clearing a deployment budget in each SDK**

A deployment's `budget` in Claude Managed Agents (beta) can be cleared with `"budget": null` and set again at a later time. A session differs: once its budget is removed, it cannot receive a new one. The clearing value is written this way:

- Python: `budget=None`
- TypeScript: `budget: null`
- Ruby: `budget: nil`
- Go: `Budget: param.NullStruct[anthropic.BetaManagedAgentsBudgetLimitParam]()`
- Java: `.budget(Optional.empty())`
- C#: `Budget = null`
- PHP: `requestOptions: ['extraBodyParams' => ['budget' => null]]`
- Rust: `.budget(Nullable::Null)`
- CLI: `--budget null`